`AwsBackend.fromEnv()` in Java and `Client::from_env()` in Rust are the from-environment helpers for building a client for Claude Platform on AWS, Anthropic-operated access to Claude through AWS. Java needs the artifact `com.anthropic:anthropic-java-aws` beside `anthropic-java`, at the same version. Rust needs `cargo add anthropic --features aws`. The service's required region and workspace ID use the variables `AWS_REGION` and `ANTHROPIC_AWS_WORKSPACE_ID`.

```java
import com.anthropic.aws.backends.AwsBackend;

AnthropicOkHttpClient.builder().backend(AwsBackend.fromEnv()).build()
```

```rust
let client = anthropic::platforms::aws::Client::from_env()?;
```